**Q: Doesn't the forms skill in HubSpot Skills - Automations.app only look at conversion? I thought consent fields were out of scope.**

Consent fields are in scope. The skill is `hubspot-forms-and-lead-capture`, one of the Agent Skills in the HubSpot Skills - Automations.app plugin on the Claude marketplace, and it audits more than conversion. It examines HubSpot forms, lead capture conversion, consent fields, and campaign source mapping. Conversion is therefore one of four audit areas. The listing words it this way: "Audit HubSpot forms, lead capture conversion, consent fields, and campaign source mapping."